Who writes the words Claude reads after a tab operation? In the browser use tool (`browser_toolset_20260801`) on the Claude API, it depends on the outcome. For a success the API writes them, and your executor (the code that runs the call) supplies a single `browser_state` block describing the tabs, adding neither text nor image. For a failure your executor writes them as plain error text in `content`, sets `is_error: true`, and includes no such block. This split governs the four tab management members: `new_tab`, `switch_tab`, `close_tab`, and `list_tabs`.